**We're starting to talk to enterprise customers and looking at selling abroad. I gather the Founder's Playbook treats the Claude Code security scan as preparation for an outside assessment at this point. Have I got that right?**

You have. According to Anthropic's Founder's Playbook, for founders approaching enterprise contracts or international markets, the Launch stage is the moment when the Claude Code security scan can help them prepare for an independent security assessment. The scan in question checks a codebase against the compliance frameworks and standards that the target market requires, and the playbook says it surfaces vulnerabilities and compliance gaps. Note the role the playbook gives it: the scan helps you get ready for the independent assessment, which is a separate step.